To keep a container image small, a release engineer baked in only the newest commits of his company's repository. Claude Code sessions on the main branch start fast, but a session on a months-old feature branch downloads an enormous amount of history.

The shallow copy is the cause. In Claude Code self-hosted environments (public beta on Team and Enterprise plans), runners execute cloud sessions in your network and can reuse a pre-warmed clone that you supply. A runner never passes `--depth` when it fetches into a clone with an `origin` remote, even if `CLAUDE_RUNNER_FETCH_DEPTH` is set. With a shallow clone, a session on a branch that forked before the clone's oldest commit downloads that branch's whole history.

He should rebuild the clone without `--depth`, with or without `--single-branch`. With a full clone, each session downloads only the commits that the clone lacks.